**I've got a plugin ID. I assume I have to page through the whole list in the Claude API to look it up?**

You don't. The Claude API's organization Plugins resource has a Get Plugin endpoint that retrieves a single Plugin by its ID. Put the ID in the path of a GET request:

```
GET /v1/organizations/plugins/{plugin_id}
```

The list endpoint, `GET /v1/organizations/plugins`, returns the Plugins created under the organization, which helps when you don't yet know the ID. Watch the HTTP method on the ID path: GET retrieves the Plugin, POST to the same path is Update Plugin, and DELETE permanently removes the Plugin with all of its versions.